**Q: The compiler says `response.parsed_output` might be null after I use `jsonSchemaOutputFormat` in the Claude TypeScript SDK. Did I wire it wrong?**

That type is expected. For structured outputs with a raw schema, the helper is imported like this and receives the JSON schema object directly:

```typescript
import { jsonSchemaOutputFormat } from "@anthropic-ai/sdk/helpers/json-schema";

const format = jsonSchemaOutputFormat({
  type: "object",
  properties: {
    name: { type: "string" },
    demo_requested: { type: "boolean" }
  },
  required: ["name", "demo_requested"],
  additionalProperties: false
} as const);
```

Pass it as `output_config: { format }` to `client.messages.parse()`. Because the schema is inline and marked `as const`, `parsed_output` is typed as `{ name: string; demo_requested: boolean } | null`, so handle the `null` case. An imported or generated schema gives `parsed_output` the type `unknown` instead.